**Q: Mobile app using Claude. Where does the API key live, and who calls what?**

The key lives on your own server, stored securely, and never in the app. In the secure architecture for an application built on Claude, the web or mobile app sends each request to your server. Your server then calls the Anthropic API, authenticating with the stored API key. Once the API responds, the server forwards the generated text back to the client, where it appears in the user interface. The app talks only to your server, and only your server talks to Anthropic. This arrangement matters because anyone could extract a key placed in client code and use it to make unauthorized requests.